Picsart Media Studio is a Claude plugin for videos and images whose output stays open to changes. Its marketplace listing states, "Every result is an editable scene you can refine and render again." A render therefore does not close off further work on the piece. The listing also says that results can be saved to the user's Picsart Drive.